**Azure CLI key setup for MCP Registry domain login**

The Azure CLI (`az`) prepares the signing key when a publisher authenticates to the official MCP Registry (currently in preview) with Azure Key Vault. The sequence logs in, sets the default subscription, creates a resource group and a key vault in `westus`, and creates an ECDSA P-384 key. DNS authentication and HTTP authentication share this preparation. The shell variables hold your own subscription name or ID, resource group, vault name and key name.

```bash
az login
az account set --subscription "${MY_SUBSCRIPTION}"
az group create --location westus --resource-group "${MY_RESOURCE_GROUP}"
az keyvault create --name "${MY_KEY_VAULT}" --location westus --resource-group "${MY_RESOURCE_GROUP}"
az keyvault key create --name "${MY_KEY_NAME}" --vault-name "${MY_KEY_VAULT}" --curve P-384
```